A genealogy service has two features written by two developers. One turns a family tree into a narrative through the Messages API. The other is a research agent built on Managed Agents. The first developer has already made her narratives generate more quickly, and the second wants to know where to make the equivalent change.

Both features can use fast mode, Claude Platform's premium-priced option for up to 2.5x higher output tokens per second. The setting reads the same in both products, `speed: "fast"`, but its location differs:

| Product | Where `speed: "fast"` goes |
| --- | --- |
| Messages API | On the request |
| Managed Agents | On the agent's model object |

The narrative feature sets the speed on each request it sends. For the research agent, the developer edits the model object in the agent's definition. Each feature needs a model that supports fast mode, such as Claude Opus 5.5.